**Q: I upgraded Claude Code and the config backup files that used to sit in my home directory seem to have gone somewhere else. I think they're under `~/.claude/backups/` now. Did I get that right?**

Yes. Claude Code 2.1.47 moved config backup files out of the root of the home directory and into `~/.claude/backups/`, with the aim of reducing clutter in the home directory (anthropics/claude-code#26130). Another change in the same release affects finding past sessions: the resume picker's initial session count went up from 10 to 50, for faster session discovery (anthropics/claude-code#26123).